Copying fields from a Security posture activity in the Anthropic Compliance API does not complete an Open Cybersecurity Schema Framework (OCSF) 1.6.0 event, because some values must come from your own code. Record when you stored the activity (`stored_at`) as milliseconds since the Unix epoch in `metadata.logged_time`. Add `host` to `metadata.profiles`. Then write three constants: `Compliance API` to `metadata.product.name`, `Anthropic` to `metadata.product.vendor_name`, and `1.6.0` to `metadata.version`.